`getTokenInfo(accessToken)` is an example function in the Authorization Patterns reference of the Zoom plugin for Claude. For Zoom Server-to-Server OAuth it obtains scopes by decoding the token as a JWT. It splits the token on `.`, and if there are three parts it base64-decodes the second part, parses it as JSON, and returns `scope`, `exp` and `aud`. A payload without a scope yields an empty string.

```javascript
const parts = accessToken.split('.');
if (parts.length === 3) {
  const payload = JSON.parse(Buffer.from(parts[1], 'base64').toString());
  return {
    scope: payload.scope || '',
    exp: payload.exp,
    aud: payload.aud
  };
}
```